Project tags apply to one type of organization: Claude Enterprise. In that beta, an organization labels claude.ai projects with its own codes, such as `cost_code` `CC-4410`, and reports group usage and cost by them. Claude Console organizations take another route, using the Usage and Cost Analytics API to break cost down by workspace.